The Google Cloud error “do not belong to a permitted customer”, seen when running a linking command from Claude Platform's Verification Portal, is resolved by your Google Cloud organization admins. Ask them to let the project grant a role to Anthropic's verifier service account; the command itself names that account. Run the command again afterward. Where the policy can only allow entire organizations, your Anthropic account team can give you the ID to allow.